# How to move an HTTP MCP server from `Mcp-Session-Id` to state handles

HTTP servers for the Model Context Protocol (MCP) that use `Mcp-Session-Id` must migrate under SEP-2567 (created 2026-03-11, Final), which removes sessions. The target pattern is an explicit state handle: an ID the server creates and the model threads through later tool calls. This walkthrough converts a shopping cart, shown in pseudocode.

```text
Before:
  add_item(...)              state looked up by Mcp-Session-Id

After:
  create_basket()            returns basket_id
  add_item(basket_id, ...)   state looked up by basket_id
```

1. **Re-key the state.** Swap the session-scoped map for one keyed by handle.
2. **Add a `create_*` tool.** Here, `create_basket()` mints and returns the `basket_id`.
3. **Add the handle parameter.** Every stateful tool, such as `add_item`, now accepts `basket_id`.

## Then protect the handle

A handle travels further than a session ID did. It can appear in chat logs, subagent prompts and copy-paste buffers, and possibly on other users' screens. The SEP names this as its main security consideration and classes it as a changed exposure surface, not a new kind of vulnerability. The recommended defense depends on whether the server authenticates requests.

- **With authentication:** let `basket_id` merely name the basket, and let the auth context of the request decide access. Google Doc IDs and GitHub PR numbers work this way. A server that checks `(handle, auth_context)` on every call is unaffected when a handle is exposed.
- **Without authentication:** no auth context exists, so `basket_id` is a capability token. Generate it with at least 128 bits of cryptographically secure entropy, never derive it from predictable inputs, and bound its lifetime. Whoever obtains it has access until it expires, so choose the lifetime with that in mind.